**We want Claude out of one Slack channel for good. I set `enabled` to `false`, so the last step is deleting the channel from Claude Tag, right?**

No, deleting it undoes what you just set. Removal through the beta Claude API endpoint `DELETE /v1/organizations/claude_tag/slack_channels/{id}` is not a way to keep Claude out of a channel. It deletes the channel's stored settings, and your `enabled: false` is one of them.

With its own setting gone, the channel goes back to inheriting. The next time Claude is used there, the channel can be set up anew, under a new identifier. The rule that `enabled` must be `false` before removal only protects against removing an in-use channel by mistake. It does not block Claude afterward.